A property management portal already relies on .NET libraries written against Microsoft's shared AI abstractions. The team wants Claude behind those libraries and has estimated the work of writing an adapter class.

That adapter ships with the Anthropic C# SDK. It provides an implementation of `IChatClient`, the interface defined in the `Microsoft.Extensions.AI.Abstractions` library. Because of it, `AnthropicClient` can be used with other libraries that integrate with those core abstractions, and so can `Anthropic.Services.IBetaService`.

```csharp
using Anthropic;
using Microsoft.Extensions.AI;

AnthropicClient client = new();
IChatClient chatClient = client.AsIChatClient("claude-opus-5-6");
```

The portal can pass `chatClient` to libraries that work with `IChatClient`, and its requests go to the Claude API. One such integration is the MCP C# SDK (`ModelContextProtocol`), whose tools can be used directly with an `AnthropicClient` exposed this way.